Before letting Claude touch her shop's checkout code, Ingrid, who runs a small online store, wants to decide how much it may do on its own. She would also like to try a different model, but she can't tell which control does what.

The setting she wants in the Claude Desktop Code tab is the **permission mode**, which sets how much autonomy Claude has. There are two ways to reach it: the mode selector in the row under the prompt box, or the **Permission mode** option in the prompt box's **+** menu. The model picker is in the same row, toward its right end. Ingrid chooses both before sending her first message, and she can change the mode or the model later in the session.